Volunteers at a village oral-history archive have hundreds of interview transcripts to turn into long narrative summaries with Claude. The building's broadband cuts out several times a day, and each cut kills whatever call was waiting for an answer. Their workaround so far is restarting the script by hand.

The Message Batches API on the Claude API suits this better. Its results are collected by polling, meaning the client checks back to see whether they are ready. No single connection has to stay unbroken while the work runs. Networks differ in reliability, and polling helps manage the risk of network trouble on a weak one.

The archive's script submits the transcripts through the Message Batches API and then polls for results whenever the line is up. It is one of the two options recommended for long-running requests, alongside the streaming Messages API.